Tokens at an event-ticketing company get replaced on a regular schedule, and its backend developer is preparing to run agents on the company's own server. He wonders whether he must design his own way to attach repositories and swap an old access token for a new one.

He doesn't have to. The requests described in the Accessing GitHub guide for Claude Managed Agents also work on a self-hosted Claude Managed Agents server, and that includes token rotation, the replacement of one token with another. The guide, at https://platform.claude.com/docs/en/managed-agents/github, covers attaching repositories and rotating tokens from a client. On the self-hosted server, sessions can still use only the Git hosts that he has allowed, so `github.com` must be listed under `git.allowed_hostnames` in the settings file.